**We're moving to Ubuntu 24.04. Is there a system setting that gets in the way of srt's sandbox?**

Yes. Ubuntu 24.04 and later enable `kernel.apparmor_restrict_unprivileged_userns` by default. The setting allows `unshare(CLONE_NEWUSER)`, the call that creates a user namespace, but strips capabilities from the resulting namespace. Anthropic Sandbox Runtime (`srt`) depends on two layers that both need capability-bearing user namespaces: bubblewrap and the seccomp isolation layer. There are two fixes. One is to disable the restriction:

```bash
sudo sysctl -w kernel.apparmor_restrict_unprivileged_userns=0
```

The other is to add an AppArmor profile that grants `userns` to the relevant binaries.